*How big were Section's ambitions for AI training? Are we talking thousands of people?*

Considerably more. When Anthropic published its case study on Section, the AI workforce transformation company planned to upskill 100,000 employees on AI that year and one million the year after, a tenfold step up. These were plans at the time of the study and should be read as targets. They came alongside the launch of ProfAI, Section's Claude-powered coach designed to deliver personalized, contextual learning at scale. Section itself had a team of 25 people when it set these goals.